A platform engineer has Claude Code call an internal web address whenever certain events happen. The company routes traffic through a proxy, and shell commands run in a sandbox. Before rolling out an update, he wants to be sure that those calls keep going out.

Those calls are HTTP hooks, and Claude Code 2.1.339 (December 7, 2026) changed how they are sent when the Bash sandbox is on. The change applied in two setups: behind a company proxy, and on a self-hosted runner that uses the `--proxy-authorization-*` flags.

The required action is the same in both. List each hook's host in this setting:

```
sandbox.network.allowedDomains
```

He should collect the host of every HTTP hook that is configured and add each one. If his hooks call three different hosts, all three belong in the list.